On its old hosting, an auction house's lot catalog tool learned its outside address from headers added by whatever sat in front of it. Connected to Claude, it now advertises an internal name.

The tool is a Model Context Protocol (MCP) server reached through an MCP tunnel in Claude Enterprise. The tunnel's proxy strips `Cookie`, `Forwarded`, `X-Forwarded-*`, `X-Real-IP`, and similar headers from requests, and it adds no forwarding headers of its own. `Host` doesn't help either, because it holds the host and port of the route's internal URL, such as `docs-mcp.example.corp:8080`.

A server that builds its public URL from `Host` or from forwarding headers therefore needs the tunnel hostname set in its own configuration. The developer enters that hostname in the catalog server's settings and stops deriving the address from incoming requests. Research preview tunnels are covered from release 3.0.0 onward.